**Structured outputs are an Opus and Sonnet thing only, aren't they?**
*I wanted to try Haiku for a tagging job but assumed it was excluded.*

Haiku is included, along with Fable and Mythos. Structured outputs constrain Claude's response to a JSON Schema, and two Haiku models support the feature: `claude-haiku-5-5` and `claude-haiku-4-5-20251001`.

The Fable models with support are `claude-fable-5-2`, `claude-fable-5-1` and `claude-fable-5`. For Mythos there are four: `claude-mythos-5-2`, `claude-mythos-5-1`, `claude-mythos-5` and `claude-mythos-preview`.

Before reusing a schema written for another model, remember that some rules and limits differ on Claude 5.5 and earlier models.